The unified HIPAA configuration on Claude Enterprise plans does not turn on any cloud feature when it is applied. Four features need two conditions before the organization's Business Associate Agreement (BAA) with Anthropic covers them: unified Claude (chat and Cowork in one experience), Claude Code cloud sessions, scheduled tasks that run in the cloud, and Remote Control. The configuration must be applied, and an Owner must have the feature turned on.